**Reusing a Claude chat project in Cowork**

Files and instructions that already live in a Claude chat project can be carried into Claude Cowork, though not by bulk upload, which is unsupported. Find the chat project through the "Search projects in Chat…" field, either among the recent ones it displays or by searching your whole list. Give the new Cowork project a name and a save location on the computer, then press "Create" to perform the transfer. The project creation option for this is "Import from project."